**Q: A teammate archived one of our Claude Platform MCP tunnels last month, and I assumed that wiped it from the Console entirely. Can I still look it up somewhere?**

Yes, archived tunnels stay visible. Open the MCP tunnels page in the Claude Console (`platform.claude.com/workspaces/default/resources/mcp-tunnels`), pick the tunnel's workspace in the sidebar's workspace picker, and filter the list by **Archived** or **All**. Either filter shows it.

What archiving removes is the tunnel's function. An MCP tunnel, currently a research preview feature, routes traffic to MCP servers in your private network, and an archived one no longer accepts connections. That state is permanent, so finding the tunnel in the list gives you no way to reactivate it.